After changing her Claude plan partway through a billing cycle, a nursing lecturer named Adaeze does the arithmetic. The time she had already paid for on the old plan was worth more than a whole cycle of the new one. She wants to know whether the difference is lost.

It is kept. On Claude Pro, Max, and Ultra plans purchased on the web, some mid-cycle plan changes leave one cycle of the new plan costing less than the remaining value of the old plan's current cycle. In that case the excess value is stored as a credit on the account.

Adaeze doesn't have to claim or activate anything, because the credit is used automatically to pay towards future invoices. When it is used, the invoice shows an "Applied balance" line, which marks a credit already on the account paying part or all of that invoice.